**Why did `ant` list commands start opening an interactive view?**

*Question:* I upgraded the `ant` CLI from 1.2.0, and now running a list command in my terminal shows an interactive view. Did I break a setting somewhere?

*Answer:* Nothing is broken; the default changed. In version 1.3.0, released on 2026-04-23, Anthropic's `ant` CLI (anthropics/anthropic-cli) made the interactive explore format the default output for retrieve and list commands. That default comes with a condition: it applies when the CLI is connected to a TTY, that is, an interactive terminal like the one you are typing in. The change named two kinds of commands, those that retrieve a resource and those that list resources, so these are where you should expect the explore format to appear.